Birdwatchers keep one season-long chat with a field-notes assistant, and its Rust developer wants the ever-growing history condensed. The existing code imports everything from `anthropic::types::messages` and sends through `client.messages()`.

Compaction fits, and because it is a beta feature of the Claude API, both of those paths change in the Rust SDK (itself in beta). The request goes through `client.beta().messages()`, which takes the types in `anthropic::types::beta::messages`. Most of them carry a `Beta` prefix, such as `BetaMessageParam`. `MessageCreateParams` has no prefix, which makes it easy to leave the old import in place, yet it too must come from the beta module.

```rust
use anthropic::types::beta::messages::{
    BetaCompact20260112Edit, BetaContextManagementConfig, BetaMessageParam, MessageCreateParams,
};

let mut params = MessageCreateParams::new("claude-opus-5-6", [BetaMessageParam::user("Hello")], 16000)
    .add_beta("compact-2026-01-12")
    .context_management(BetaContextManagementConfig::new().add_edit(BetaCompact20260112Edit::new()));
let message = client.beta().messages().create(&params).await?;
params = params.add_message(message);
```

The final line appends the whole reply, compaction blocks included.